**Why does my cited Claude response have several text blocks?**

*My parser reads only the first text block of the response. Since I enabled citations on my documents, I'm showing users just part of the answer. Is something broken?*

Nothing is broken; the parser's assumption no longer holds. When citations are enabled in the Claude Messages API, a response might include multiple text blocks. Each block can contain a claim that Claude makes along with a list of citations supporting it, and each citation references a specific location in one of your documents. Loop over all of the text blocks to display the complete answer, and attach each block's citations to that block's text so users see which evidence backs which claim.